# Glossary: identifiers in a Compliance API export

The Compliance API gives Claude Enterprise organizations access to claude.ai chats, files and projects through a Compliance Access Key with the `read:compliance_user_data` scope. An export handles several kinds of identifier, and each has its own destination. For downloads and metadata, the place an ID was found decides the endpoint, whatever its prefix.

**ID from `files`.** A file or text attachment listed on a chat message. Its content is at `/v1/compliance/apps/chats/files/{id}/content`.

**ID from `generated_files`.** A file that Claude created through tool use. Its content is at `/v1/compliance/apps/chats/generated-files/{id}/content`. Download a Claude-generated file and Get generated-file metadata both take every ID in this array.

**`project_file` attachment ID.** A project-level upload that is handled exactly like an ID from `files`, through Download file content and Get file metadata.

**`project_doc` attachment ID.** A project document with a separate pair of endpoints: Get project document content returns plain text, and Get project document metadata returns the metadata alone.

**Artifact `id` and `version_id`.** An artifact is a versioned document, such as code or Markdown, that Claude wrote in a chat. The `id` stays stable across revisions, and every revision gets a new `version_id`. Download artifact content wants the `version_id` and answers with JSON: `content` (the text of that one version), `title` and `artifact_type`.

**`tkey_` ID.** The ID of a tag key, where a tag is a key-value pair such as a cost code. These IDs appear in the Activity Feed's `claude_chat_tags_updated` activity, which names the keys that changed and reveals neither their text nor their values. To learn the text, get the tag key by its ID using an Enterprise Admin API key that holds the `read:project_tags` scope.